Rafael's team pinned Claude Code to an old release, and their build tool swaps symbolic links while sessions run. A teammate on a newer release sees `Refusing to read` messages that Rafael never gets, and he assumes his setup is the healthier one.

Silence on an old version proves little. Since v2.1.251, Claude Code confirms a path's resolution again when a tool opens a file or starts a search, and refuses if the path no longer leads where the permission check approved. Before v2.1.251 that second check covered only file writes, so a link replaced after the permission check could redirect a read or search to a different location with no message.

Those earlier versions show only three such refusals, all for writes: `its parent-directory symlink resolution changed after permission was checked`, `Refusing to write through symlink`, and `Refusing to write into symlinked directory`. Upgrading to v2.1.251 or later extends the check to reads and searches.